**What has to be waiting for a budget update to start work**

Updating the budget of a Claude Managed Agents session (beta) starts work only if something paused at the budget is still waiting: a dynamic workflow run, a thread, or a run's ending notice that the agent hasn't read. A notice held back by your own interrupt is excluded from that list. With none of these left, the session doesn't start anything. It emits a fresh `session.status_idle`, and the visible difference is that `budget_reached` is gone from it.